By default, the `tool.output` span event in Claude Code's OpenTelemetry traces leaves out tool content, which protects sensitive data. Adding it requires tracing plus an opt-in from the shell, user settings, or managed settings; project and local settings count only for off values. The opt-in affects that span event, whereas tool content on span attributes has different gates. The variable to set to `1` is `OTEL_LOG_TOOL_CONTENT`.